**Decision guide: is this use allowed under the SIL Open Font License 1.1?**

The SIL Open Font License (OFL) Version 1.1 covers the fonts listed in the third-party notices of Anthropic's anthropics/skills repository. The starting point is a free-of-charge grant: anyone who obtains a copy of the licensed files (the "Font Software") may use, study, copy, merge, embed, modify, redistribute and sell modified and unmodified copies, subject to five conditions. The following questions test a plan against three of those conditions.

**Will the font be sold by itself?** If so, condition 1 rules the plan out. The ban covers the Font Software as a whole and each individual component, whether changed or unchanged.

**Is the result a Modified Version?** It is when any component of the files as the Copyright Holder(s) distributed them (the "Original Version") has been added to, deleted or substituted, in part or in whole. It also is when the format has changed or the Font Software has been ported to a new environment.

**If it is modified, does it use a Reserved Font Name?** These are names specified as reserved after the copyright statement. IBM Plex Mono, for example, is listed with the Reserved Font Name "Plex". Condition 3 allows a Modified Version to use such a name only when the corresponding Copyright Holder grants explicit written permission. The rule applies solely to the primary font name that users see.

**Will the font go out under a different license?** Condition 5 prohibits that. All of the Font Software or any part of it, modified or not, must be distributed entirely under the OFL.

**Is the output a document made with the font?** In that case the requirement to remain under the OFL does not apply to the document.